**The sequence of a QuickBooks report run**

This timeline arranges the rules of the report-builder skill, from Anthropic's small-business plugin in the anthropics/knowledge-work-plugins repository, in the order in which a report meets them.

**Before any call.** Claude matches each metric to a report using the skill's `reference/data_sources.md`, the file that maps metrics to connectors. In QuickBooks, cash position is on the balance sheet and payroll expense is in the payroll lines of the Profit and Loss report (P&L). Revenue by location or class needs the P&L split by class or location, sales by product has its own summary, and accounts receivable (AR) aging uses the AR aging summary.

**While preparing the calls.** Aging requests always get narrowing arguments. A top-N cap keeps only the biggest balances, a days-overdue minimum removes the current bucket, and a dollar minimum removes the long tail of small balances. The skill recommends "the twenty largest balances at least one day overdue" as a shape that always fits. If every line is needed, the detail report is pulled customer by customer.

**At the pull.** All data is requested in a single parallel batch. Serial pulls are ruled out.

**When responses return.** QuickBooks may come back empty, mid-sync or with an auth error. Claude then labels the affected metrics "n/a — QuickBooks unavailable" and carries on with the other connectors, with no retry loop and no request that the owner reconnect during the report.

**Before calculating.** In the sales-by-customer summary, rows whose metadata type marks them as a total are dropped and the parent summary row is kept. This happens ahead of any ranking, sum or concentration figure, because the skill says concentration built on unfiltered rows is wrong every time.